A JSON file of metrics pulled from a TRES Finance XLSX export is what the following command writes to the path given by `--output`:

```bash
python /path/to/skill/scripts/analyze_report.py "/path/to/uploaded/file.xlsx" --output /path/to/output.json
```

There is a fallback for two cases, a script failure and a report type that the script does not yet support. In either one, Claude is instructed to open the workbook with openpyxl and analyze it inline. The script and the fallback are both part of the tres-report-analyzer skill in the TRES Finance plugin for Claude Code.